**Worked example: a day with Remote Control and cloud sessions**

Priya keeps several projects under one folder on her laptop, which runs Claude Code 2.1.340. In that folder she starts Remote Control, so that she can open sessions on the laptop from claude.ai/code:

```bash
claude remote-control
```

At claude.ai/code she wants a new session in the `api` subfolder. She uses the folder picker, added in the 2.1.339 release (December 7, 2026), which starts a new session in a subfolder of the folder where `claude remote-control` runs. It requires Claude Code v2.1.334 or later, and her version qualifies.

Some of her sessions use Code Mode in place of the ordinary tools. Version 2.1.339 added Remote Control to Code Mode, together with the `/background` and `/fork` commands, so all three are available to her there.

After lunch she signs the laptop in to a different account, and Remote Control stops. Version 2.1.340 (December 8, 2026) introduced that behavior. The same release changed Remote Control in the desktop app to start without earlier messages that belong to another account.

In the evening she tidies up in Claude Code on the web. One idle cloud session still has background tasks running. The 2.1.340 release changed archiving an idle cloud session to usually skip the confirmation in that situation, yet archiving can stop those tasks. She waits for the tasks to finish and archives the session afterward.